**A folder with an unusable `.git` on a remote host**

Until 2026-11-10, picking a folder on an SSH or WSL host where Git could not use the `.git` still produced a Code session, only one with no worktree. Claude Desktop v5.1231.0 replaced that outcome with a refusal in most cases, though not all, and with an explanation on the card. The change concerned worktree sessions on those two kinds of host.